Amara's Claude Code plugin creates, lists and closes tasks through one MCP server, and she doesn't want to write near-identical fake answers for three tools.

In Claude Code plugin evals (`claude plugin eval`), an optional `_server.md` file in `mocks/<server>/` handles this. It is a single `type: agent` mock, meaning the judge model follows its body and acts as the server. It answers the tools listed in its `tools:` frontmatter key:

```markdown
---
type: agent
tools: [create_task, list_tasks, close_task]
---
Act as a task tracker and keep answers consistent with earlier calls.
```

A `<tool>.md` for the same tool takes precedence, so adding `close_task.md` replaces the shared mock for that tool.

She also wants to validate inputs with an `expect:` guard. In `_server.md` that guard is a load error unless `tools:` lists a single tool. With three tools listed, the guard belongs on the individual `<tool>.md`.